Executor-dependent exceptions account for two of the documented cases where a multi-model topology (a team of models) deserves a preflight in an eval-driven Claude cost-reduction search. The executor is the model that carries out the work. In the first case it is constrained to be cheap or non-Claude, and a single up-front plan call by the strong model, with zero mid-run interaction, can pay. In the second it is genuinely weak, and advisors pay below the lead's tier, with a floor on that benefit.